`prompts/04-translation-kickoff.md` is the translation kickoff prompt in the Claude Code Migration Kit, a starter kit for running large-scale language migrations with Claude Code, published in the GitHub repository anthropics/code-migration-kit-with-claude-code. It belongs to Step 3 of the kit's six-step process, the step in which agents translate source files into the target language. Its timing has a condition attached: the prompt is used only after the stress test has been signed off.